**When enabling a Claude Code plugin also declares its marketplace**

An administrator normally requires a Claude Code plugin by registering its marketplace in `extraKnownMarketplaces` and listing the plugin in `enabledPlugins`. Anthropic's official marketplace lets the administrator skip the first step: setting one of its plugins to `true` in `enabledPlugins` is enough to declare it. An explicit `extraKnownMarketplaces` entry is still needed to register it fleet-wide with none of its plugins enabled. This marketplace is named `claude-plugins-official`, and its plugins are written as `name@claude-plugins-official`.